**Model IDs accepted with Resumable Messages**

Resumable Messages, the beta feature that continues a paused Claude API turn with a resumption token, works with these model IDs:

- The Opus models are `claude-opus-5-6`, `claude-opus-5-5`, `claude-opus-5` and `claude-opus-4-8`.
- The Sonnet models are `claude-sonnet-5-6`, `claude-sonnet-5-5` and `claude-sonnet-5`.
- The Haiku model is `claude-haiku-5-5`.
- The Fable models are `claude-fable-5-2`, `claude-fable-5-1` and `claude-fable-5`.
- The Mythos models are `claude-mythos-5-2`, `claude-mythos-5-1` and `claude-mythos-5`.